Selecting a Cowork project in the sidebar starts a new Cowork session configured for that project. Its folders are mounted, so Claude can work in them, and its standing instructions are applied. Any files Claude creates during the session land in the project's folders. What Claude learns along the way is saved to the project's memory, a store scoped to that project, so it is available next time.